**Does it matter how I'm signed in when I create a Bedrock agent through Terraform? I assumed I'd have to be an IAM role.**

Your assumption is right. The `anthropic_beta_bedrock_agent` resource in the Anthropic Terraform provider creates a Claude Managed Agents agent on Amazon Bedrock, and it requires `execution_identity`, the IAM role that the agent's sessions can take when their create-session request names none. Only a caller that signs in as an IAM role is able to send a role.

Those two rules combine. A create-agent request without a role, or with an empty one, is refused by Amazon Bedrock with a 400 error, and only a caller signed in as an IAM role can supply that role. As a result, only such a caller can create the agent.